# System reminders in the Claude Agent SDK

When an agent runs on the Claude Agent SDK, Claude reads more than the system prompt and the prompts that your code sends. Claude Code also adds messages called **system reminders** to give Claude context, such as the contents of CLAUDE.md files. They are sent in the conversation and not in the system prompt. For that reason most of them reach Claude whether the session uses the `claude_code` preset (the system prompt of the Claude Code CLI) or a string of your own in `systemPrompt`.

## The reminders most likely to change an agent's behavior

| Reminder | What it contains |
| :- | :- |
| Project instructions | The CLAUDE.md files that the `settingSources` option loads |
| Output style instructions | The active output style's instructions, in the main conversation |
| Commit and pull request attribution | The `Co-Authored-By` trailer and pull request footer from the `attribution` setting |
| Hook output | Text that your hooks return as `additionalContext` |
| Available skills | Names and descriptions of the skills Claude can call |
| Available subagents | Names and descriptions of the subagents Claude can start |
| Task list nudges | A prompt to update the task list |
| File-changed notes | A note about a file that changed on disk |

The last two depend on events in the session. A task list nudge is sent when Claude has not touched the task list for several turns, and only in a session that has the task-tracking tools. A file-changed note concerns a file that Claude edited earlier and that has since changed on disk.

Project instructions come with framing of their own: Claude Code puts a line before the CLAUDE.md content telling Claude that these instructions override default behavior.